**Can I try my plugin in Claude Code without pushing it anywhere first?**

*I have a plugin folder on my laptop with a manifest and one skill. Do I need to publish it before I can see whether it works?*

No. Claude Code can load a plugin straight from your working copy. Start a session with the `--plugin-dir` flag and give it the path to the plugin folder. For a plugin in a folder named `expense-reports`, run this from the directory that contains that folder:

```bash
claude --plugin-dir ./expense-reports
```

The session starts with the plugin loaded from your local files, so you can test it before anything goes to GitHub. The relative path in that example works from the parent directory, so run it there and not from inside `expense-reports`.